Section 10.1.4 (Future Use of Stored Specimens and Data) of the FDA/NIH clinical protocol template in Anthropic's clinical-trial-protocol skill instructs the writer to include a statement that genetic testing will or will not be performed. For further information on future use of study records, it refers readers to Section 10.1.3, Confidentiality and Privacy, and to Section 10.1.9, Data Handling and Record Keeping.